**Four assumptions to drop when reading Claude Tag credentials**

Each item states a belief about Bundle credentials, the secrets that Claude Tag stores for Claude's requests, and then what the Claude Tag API does. The API is a beta for Claude Enterprise organizations only.

**"Any type that the API lists, it can also edit."** A list can include `aws_sigv4` or `oauth2_authorization_code` credentials. Neither is among the four types that the API adds, which are `bearer`, `basic`, `gcp_service_account_key` and `oauth2_jwt_bearer`. Both come back with `read_only` as `true`, and people edit and delete them in claude.ai.

**"A `bearer` credential is always editable."** Type is one cause of `read_only` among three. A credential is also read-only when it has a setting that the API lacks, or when Claude can't use it because approval is pending or it isn't enabled in claude.ai.

**"`null` in `path_prefixes` means all paths."** The confusion is understandable: sending JSON `null` in a request stores an empty list, and an empty list matches every path. In a response for a read-only credential, `null` is a fixed value that hides the paths. It appears as `None` in Python and Rust, `nil` in Ruby and Go, and `Optional.empty()` in Java. The paths are visible in claude.ai.

**"Every `400` carries an error code."** Some do: `credential_read_only` for updating or deleting a read-only credential, and `credential_limit_exceeded` for adding to a Bundle that holds 100. A field outside its limit, for example a 256-character `display_name`, yields `400` with no code at all.